Tokens from an interactive sign-in with the Claude Platform `ant` CLI keep the workspace they were issued for, even after someone points the profile (the named record of that sign-in) at a different one. Only a fresh `ant auth login` under the same profile produces a token for the new target. The edit with this limited reach is `ant profile set workspace_id`, which records the target in the config and leaves existing credentials as they were.